**Element references that no longer resolve**

An element reference, such as `ref_3`, identifies a page element in the Claude API's browser use tool (`browser_toolset_20260801`). If the reference has gone stale or your application doesn't recognize it, the error text can both identify the reference and give Claude a route to recovery:

```json
{
  "type": "tool_result",
  "tool_use_id": "toolu_01D7FLrfh4GYq7yT1ULFeyMV",
  "toolset_name": "browser",
  "is_error": true,
  "content": "Error: ref_3 is stale or not found on the current page. Re-read the page to get fresh references."
}
```